For a runbook at a water-utility billing vendor, a developer wants to describe what correct output looks like when someone identifies the certificate authority (CA) of a Claude Enterprise MCP tunnel install, and what to do with it.

The CA fingerprint commands for Helm, Docker Compose and your own server certificate all print the CA certificate's SHA-256 fingerprint as 64 lowercase hexadecimal characters with no colons. The Docker Compose version, run in the deployment directory (on the first host if you added hosts), shows the shared ending:

```bash
sudo cat data/ca.crt | openssl x509 -noout -fingerprint -sha256 | cut -d= -f2 | tr -d : | tr A-F a-f
```

Here `tr -d :` removes colons and `tr A-F a-f` lowercases the letters. Compare the result with the CAs under **Certificates** on the tunnel's page. These commands apply on release 3.0.0 or later; before that, ask your Anthropic account team and revoke no certificate until then.